Claude Cowork lets you delegate multi-step work to Claude. Delegation in Cowork involves four activities: setting up workspaces, giving Claude context, running task loops, and using plugins. The plugins serve research, documents, and browser tasks. Together these support the basic Cowork pattern, in which you brief Claude on a task, step away, and later review what it produced.